**Breaking plugin usage out per member**

Ungrouped plugin analytics rows do not say which member produced the activity. To see usage per person, send `group_by[]=user_id` to `GET /v1/organizations/analytics/plugins`, the Claude API's beta Get Plugin Usage endpoint, with an API key that has the `read:analytics` scope. Each grouped row then identifies its member by a tagged identifier of the form `user_...`. The field holding that identifier, absent under any request not grouped this way, is `user_id`.